**Comparison: a ticket, a VOD channel and a video in the Zoom Events API**

The Zoom Events API, as listed in the partner-built Zoom plugin for Claude in Anthropic's knowledge-work-plugins repository, addresses single resources by ID. A ticket and a Video On-Demand (VOD) channel support the same three methods, while a video is handled through two different paths.

| | Single ticket | Single VOD channel |
|---|---|---|
| Path | `/zoom_events/events/{eventId}/tickets/{ticketId}` | `/zoom_events/hubs/{hubId}/vod_channels/{channelId}` |
| Parent | Event | Hub |
| GET | `getTicketDetails` | `getVODChannelDetail` |
| PATCH | `Updateticket` | `UpdateVideoChannel` |
| DELETE | `deleteTicket` | `DeleteVODChannel` |

Both resources are retrieved with GET, updated with PATCH and deleted with DELETE. They differ in the parent identifier: a ticket is reached through its event, and a channel is reached through its hub.

Videos split their operations by purpose. Membership in a channel is managed beneath the channel, at `/zoom_events/hubs/{hubId}/vod_channels/{channelId}/videos`, where GET lists the videos (`ListVODChannelVideos`) and POST adds them (`AddVODChannelVideos`). Deleting one video from the channel requires three identifiers, through `DELETE /zoom_events/hubs/{hubId}/vod_channels/{channelId}/videos/{videoId}` (`DeleteVODChannelVideo`).

Metadata for a video is managed at a shorter address, `/zoom_events/videos/{videoId}/metadata`, which contains no hub ID and no event ID. That path offers GET (`getVideoMetadata`) to read the metadata and PATCH (`updateVideoMetadata`) to change it.

Counted by path parameters, video metadata takes one, a ticket or a channel takes two, and deleting a video from a channel takes three. All of these paths follow the base URL `https://api.zoom.us/v2`.